# Showing reasoning in one pane and the answer in another

A terminal tool for debugging SQL queries has two panes: one for Claude's thinking and one for the suggested fix. The Rust developer calls `message.text()` and gets the reply's text, but has nothing to fill the first pane with.

In the Anthropic Rust SDK (beta), `text()` returns only text. A reply is made of content blocks, stored in `message.content`, and other kinds of content are read by matching on each block:

```rust
let message = client.messages().create(params).await?;
for block in &message.content {
    match block {
        ContentBlock::Thinking(block) => println!("Thinking: {}", block.thinking),
        ContentBlock::Text(block) => println!("{}", block.text),
        _ => {}
    }
}
```

A `ContentBlock::Thinking` block keeps its content in `block.thinking`, and a `ContentBlock::Text` block in `block.text`. The `_ => {}` arm skips every other block type. The tool swaps each `println!` for a write to the matching pane.